`include_inherited=true` changes what the beta Claude Tag List Slack Channels endpoint of the Claude API puts in each channel's `settings`. The object then holds the values that apply in the channel after the settings levels above it are taken into account, and every member of `sources` names the level that a value comes from. If one of the settings levels cannot be read, the request fails with HTTP 503 instead of resolving against it.

```bash
curl -G https://api.anthropic.com/v1/organizations/claude_tag/slack_channels \
    -H 'anthropic-version: 2026-10-21' \
    -H 'anthropic-beta: experimental-claude-tag-2026-10-21' \
    -H "Authorization: Bearer $ANTHROPIC_API_KEY" \
    -d 'slack_workspace_id=T0123ABCD' \
    -d 'include_inherited=true'
```